**I'm new to our finance team and keep getting asked things like "why is spend up?" If I put that kind of question to Rillet, does it only read from last month's exported reports?**

No, the agents work from live data. Rillet is an agentic ERP (enterprise resource planning system) powered by Claude, and its Claude Marketplace listing says you can ask questions about revenue, cash, spend or balances. AI agents then investigate using live general ledger data and source transactions. The general ledger is the company's main record of its accounts, and source transactions are the individual transactions underlying those figures. A question about spend falls within the four topics the listing names, which it groups under the heading "Get instant financial intelligence."